**A leftover prefix or a forgotten workspace in an AWS KMS policy**

Pasting an Anthropic organization ID with `org_` still at the front is one way to fail verification of a customer-managed encryption key (CMEK) on AWS KMS, because the key policy expects the bare UUID. Leaving an attached workspace's compartment ID out of the policy's workspace list is another, since every workspace using the key has to appear there. The organization ID belongs in the `org_uuid` condition, and the compartment IDs belong in a `compartment_uuid` condition.